Administrators who look for plugin controls in Claude Desktop on 3P will find a Plugins category holding exactly two settings, each of which the Admin Console supports. The one labelled "Organization plugin settings" is written in managed configuration as `orgPluginSettings`. The one labelled "Plugin marketplaces" has the key name `allowedPluginMarketplaces`.